Who started the work decides between two Model Context Protocol features. If something occurs upstream without the client asking, like a repository push, the client can subscribe to it with the Beta MCP Events extension. If the client kicked off a long-running operation and now awaits its outcome, Events is not the feature for the job, and the client should use MCP Tasks.